Sometimes the evidence runs out. You resent or looked up a failed upload in Claude Platform's Plugins API, found a plugin or version that might be from your attempt, and cannot confirm it. Perhaps several runs share the API key and the notes you hoped to match are missing. Do not assume the object came from you; count it as belonging to someone else. A `null` in `release_notes` is the named example of this case, and any other inability to tell gets the same treatment.